Most software supply chains consist mostly of open source, and most open-source projects offer no service-level agreement or commitment to keep security high. Anthropic cites these points in its post "Preparing your security program for AI-accelerated offense" as grounds for checking the security of open-source dependencies. A team that wants to spot unmaintained packages can add a tool to its continuous integration (CI) that rates each dependency automatically, using signals such as maintainer activity, signed releases, fuzzing coverage and branch protection. The tool Anthropic names for this is OpenSSF Scorecard.